When a Claude Code plugin declares an MCP server under the same name in both its `.mcp.json` and its manifest, the manifest version wins and takes the place of the other. Manifest servers can be written directly as an inline server map, referenced by a path to a JSON file, or supplied as an array of those forms. All of them go under the manifest key `mcpServers`.